A translation agency wants an agent to review its terminology every Friday. The developer's first plan is to attach the glossary as an uploaded spreadsheet, or to mount the Git repository where the glossary lives, and run the job on the agency's self-hosted Claude Managed Agents server.

Neither attachment will work there. A scheduled deployment, which runs an agent at set times, is created on a self-hosted server the same way as on the hosted service once the client is pointed at your server. The self-hosted server, however, accepts only user messages as initial events and only memory stores as resources. A repository or an uploaded file can't be used.

The developer therefore keeps the terminology in a memory store attached as the resource and puts the Friday instructions in a user message.